An engineer inherits a C# service that writes product descriptions for an online furniture shop. She is asked which version of the Claude API it talks to, searches the code, and finds only this:

```csharp
using Anthropic;

AnthropicClient client = new();
```

Every request to the Claude API uses an API version, even when the application code never names one. With the Anthropic C# SDK, the installed package decides it: requests use the API version that was current when that SDK's major version was released. The major version is the first number of the package version, such as the 13 in 13.0.0.

To answer the question, she checks which version of the `Anthropic` NuGet package the project references and reads its major number. One known marker helps: SDK version 13.0.0 is the first whose requests use API version `2026-10-21`.